**Comparison: three ways to verify an agent's work in the Claude Agent SDK**

In "Building agents with the Claude Agent SDK" (September 29, 2025), Anthropic says the key to verification is giving Claude concrete ways to evaluate its work. It reports three approaches as effective, and it does not rate them equally.

| Approach | How it works | Anthropic's assessment |
|---|---|---|
| Defining rules | The output is checked against clearly defined rules, and the agent is told which rules failed and why. | It is the best form of feedback. |
| Visual feedback | Screenshots or renders of the output are given back to the model. | It can be helpful for visual tasks such as UI generation or testing. |
| LLM as a judge | Another language model judges the output against fuzzy rules. | It is generally not very robust and can carry heavy latency tradeoffs. |

Rules suit anything that can be stated exactly. Anthropic calls code linting an excellent example and says deeper feedback is better, which is why generating and linting TypeScript usually beats generating pure JavaScript: TypeScript adds multiple layers of feedback. For an email agent, one rule throws an error when an address is invalid, and a second checks whether the user has written to that address before, with a warning as its outcome.

Visual feedback fits cases where appearance matters. An HTML-formatted email can be screenshotted and returned to the model, which checks the result against the request and refines it over several rounds.

A judging model covers qualities that resist exact rules, such as whether a draft's tone matches the user's previous messages, which a separate subagent might assess. Anthropic says this can help in applications where any boost in performance is worth the cost.